# Script review: a host housekeeping job that touches `/mnt/memory`

An operations engineer proposed this script for a machine whose worker serves Claude Managed Agents sessions with memory stores (beta in self-hosted sandboxes):

```bash
find /mnt/memory -name '.*' -type f -delete
mkdir -p /mnt/memory/tmp
pkill -9 -f worker.py
```

**Line 1 removes the marker files.** Each store directory holds `.anthropic-memory-store`, a file that ties the directory to its store and must stay in place. If it's missing or altered while the directory still holds files, the worker won't sync that directory, and it won't remove the directory when it finishes with the session.

**Line 2 creates a false scratch area.** Under `/mnt/memory/`, only the store directories are meant for writing. The worker's file tools would refuse to write to `/mnt/memory/tmp`, and anything a shell command saved there would never reach a store.

**Line 3 kills the worker.** A killed worker performs no teardown, so edits that haven't synced are lost and the store directories remain on disk. Leftovers matter because the worker fails a work item when anything already exists at a store's path. A graceful stop during a session is the better tool, as is stopping the session's work item. In both cases the worker uploads new and changed files and removes the store directories, although it sends no deletions to the store.

**The motive behind the script.** The engineer was clearing directories so that a second session could use a store that a running session had mounted. Cleanup can't achieve that, because both sessions need the same path and so can't mount one store on one filesystem simultaneously. Each session needs its own filesystem. Running one sandbox per session provides that automatically, and a single host can run many such sandboxes.